Twenty cases, two reps (repeat runs) each and four rounds make 160 transcripts, and pasting them all into one HTML file would bloat it. The same multiplication hits tool results and large artifacts. An eval hillclimb, which improves a Claude app round by round, avoids this on an extra results page beyond `report.html` by linking that material. Only the artifact behind a grade is shown inline, unless it belongs to the held-out test split. Viewing transcripts side by side is an addition made on request.